Of the three enforcement states in Inference hooks (off, shadow and enforcing), shadow mode is the one for tuning a policy. Inference hooks are a Claude Enterprise feature that asks an organization's AI security server for allow or deny verdicts. In shadow mode the server gets everything the organization chose to check, from live traffic, and answers exactly as it would when enforcing. A deny has no blocking effect, and a request goes on to the model even if the server can't be reached. One exception applies: when the beta **Check files** switch is on, a few files are still refused.